**I'm new to this, so bear with me. If I have a little bot built and hosted through the Server4Agent plugin, I'm assuming it stays up once I finish the chat. Have I got that right?**

Yes, that matches how the plugin is described. Server4Agent, a plugin in the Claude marketplace, includes a component named server4agent, and the listing says that this component builds and hosts projects "at a live URL on a persistent server that keeps them running after the conversation ends." Bots are among the project types it names, along with web pages, sites, apps, APIs and scheduled jobs. By that description, the end of your conversation doesn't take the bot down, because it runs on the persistent server.